Ahead of a product launch, a maker of home routers is planning capacity for its firmware support assistant. The spreadsheet has one row, for the main Claude model, because the engineer assumes the backup model rides along on the same allowance.

It doesn't. The assistant uses server-side fallback, the Claude Messages API beta (`server-side-fallback-2026-07-01`) that reruns a request on another model when a safety classifier declines it. Each attempt counts against the rate limits of the model that ran it: the first attempt against the requested model, the retry against the fallback model.

When the fallback model has no room left, the app receives the refusal. The spreadsheet therefore needs a second row, with the fallback model's limits sized for the number of refusals expected at launch. A rate limit on the first model is a different case; it comes back as usual and triggers no fallback.